**Q: For an org-wide Tres commit, I can leave `internalAccountIds` out of the variables entirely, right?**

Right. Step 3 of the tres-data-collection-commit skill, from the TRES Finance plugin for Claude Code, asks whether to collect data for all wallets in the org or only for specific wallets. When the user chooses all wallets, `internalAccountIds` is set to `null`, and the skill allows two ways of doing that: pass `null` explicitly, or omit the field from the mutation variables. The field carries a list of wallet IDs only when the user picks specific wallets for the commit, which is Tres Finance's on-chain data collection run.